**Network destinations needed to start self-hosted Claude Managed Agents**

A machine that can't reach GitHub releases, Docker Hub or the Alpine package repositories lacks a prerequisite for starting self-hosted Claude Managed Agents with Docker Compose. Having the release archive on disk is not enough for the initial start, since content is pulled from all three. The step that makes these pulls is the stack's first build, triggered by `docker compose up --build -d`.